**Reading material that doubles as a command**

An agent asked to process a document may find instructions concealed in it, and those instructions can redirect the agent's work. A developer cannot count the model's conduct as a security control against this, even though Claude has inherent resilience to such attacks. What caps the damage of a successful attempt is the set of security settings on the Claude Managed Agents (beta) deployment, such as the smallest tool set. The name for this kind of attack is prompt injection.